Agents became practical for many teams, by Anthropic's account, once they could get a harness that was already tuned for Claude, included infrastructure primitives and improved whenever Claude Code improved. A harness is the loop and supporting machinery around the model, and teams had previously maintained homegrown versions. What replaced those loops was access to the machinery behind Anthropic's coding tool Claude Code, which Anthropic released to developers as the Claude Agent SDK.